Six rows tell a teacher where a math check sits. The first pairs the CCSS code with the standard's language quoted verbatim from the retrieval; the second gives the grade; the third labels rigor; the fourth states the learning goal; the fifth lists one to three prerequisite standard codes with a short gist each; the sixth, "Leads to", gives one or two codes. The rigor row offers four options:

```html
<span class="meta-label">Rigor</span>
<span class="meta-value">[Conceptual / Procedural / Application / Mixed]</span>
```

In this order, with contents per `references/math.md`, they form the teacher guide's meta block in Anthropic's `k12-check-for-understanding` skill, found in `anthropics/k12-teacher-skills`.